Ten minutes after changing a workspace setting for a plant-care chatbot, an admin sees no difference and considers changing it back and forth. She also keeps a sticky note reminding her to repeat the change on every workspace the nursery creates.

The setting is Anthropic Human Review, under which a small Anthropic team can review what automated safety monitoring finds. On Claude Platform, an Organization Admin configures it per workspace on the Data retention page at https://platform.claude.com/data-controls/retention. A change can take up to 2 hours to apply, so ten minutes without a visible effect is within the expected window.

The sticky note can go too. A workspace policy, set on the organization's same Data retention page, enforces Anthropic Human Review settings across the organization's new workspaces.